An aquarium's developer is about to build a tool server that reports feeding schedules to an agent, and has two decisions to make: how the agent will reach the server, and which transport to implement.

Claude Managed Agents (beta) connects to MCP (Model Context Protocol) servers in two ways. A remote MCP server exposes an HTTP endpoint, and a private MCP server is reached through MCP tunnels. A schedule server hosted remotely with an HTTP endpoint takes the first route, and one kept private takes the second.

For the new server, the transport to support is MCP's streamable HTTP. The SSE transport is deprecated. If the aquarium also uses an existing server that supports only SSE, that one still works, since Managed Agents falls back to it automatically.